**Q: I stepped out and my Claude Code goal finished while I was gone. I figure the details vanish once it clears?**

Not within the same session, provided the goal was achieved or ended by its own stop rule. Run the command with no arguments:

```text
/goal
```

If no goal is currently active but one ended in either of those ways earlier in the session, the status in your terminal shows that goal's condition. It also reports how the goal ended, along with its duration, its turn count and its output tokens. If you have since set a new goal, the status describes that active goal instead.